**Avoiding weak postmortem drafts**

Postmortems can rest on recollection, pin everything on a single scapegoat, or use language that fails review. Each problem has a fix in the prompt given to Claude Cowork. For an evidence-based timeline, tell Claude to reconstruct events with timestamps rather than summarize. A true causal chain comes from requesting root cause and contributing factors separately. Wording centered on what the system did comes from stating a blameless tone.